Least Agency is the principle in Anthropic's "Zero Trust for AI Agents" guide that agents should access only the systems necessary for their function. The guide prescribes it together with deny by default, at all times, and says the best way to apply it is to limit the access of the accounts provided to agents. For a database reached by API, access would be limited to read unless the agent needs write, and reads would cover only the data required for its duties. A compromised agent or stolen credentials would then have a severely limited blast radius.